`cma-server-admin` is a command name that doesn't apply when you roll self-hosted Claude Managed Agents back to 0.14.0 or earlier, where the command is called `cma-onprem-admin`. The `cma-server` Compose service has a different cutoff: it is named `cma-onprem` on 0.15.0 or earlier. Rollback commands use the old release's names, so a rollback to 0.15.0 changes only the service name, while a rollback to 0.14.0 changes both.